An engineer at a Claude Enterprise organization who has no key yet for pulling token and cost history needs the organization's primary owner to act. The key must carry the `read:analytics` scope, and it is created in claude.ai once the primary owner has turned on the Analytics API there. Enabling comes first and key creation second. With that key, the engineer can query the beta Usage and Cost Analytics API.